Lena automates onboarding for her engineering department. Her script grants pipelines developer-level Claude API access without trouble, and now she wants the same script to give one automation job organization-wide admin rights.

The permissions come from the `oauth_scope` parameter of a federation rule, the rule that turns an external identity token into an Anthropic access token. It is a space-separated list of OAuth scopes granted on the minted token:

```json
"oauth_scope": "workspace:developer"
```

Her script calls the beta endpoint `POST /v1/organizations/federation_rules` with an OAuth token holding `org:admin`. With an OAuth token she can set, and manage rules that use, `workspace:developer` or `workspace:inference`. Other scopes, such as `org:admin`, may need a Console session. Lena keeps the script for the two workspace scopes and plans to use a Console session for the admin-level rule.